**From no account to a working call with Anthropic as operator**

A team wants Claude API endpoints of the form `/v1/{endpoint}`, Google Cloud credentials, and charges on its Google Cloud bill. Two tasks stand between that team and a response from Claude: getting the account ready, then sending an initial request. Instructions for both are at https://platform.claude.com/docs/en/build-with-claude/claude-models-on-google-cloud/anthropic-managed, the guide for Claude Models on Google Cloud (Anthropic managed). In the Google Cloud console, this offering appears as the option labeled **Anthropic managed**.